A code-review bot needed one additional tool for a single large repository. Its maintainer passed only that tool when starting the run, and the session's configuration came back without any of the agent's usual tools.

Claude Managed Agents (beta) treats values in an `agent_with_overrides` object, the form of `agent` that adjusts configuration for one session, as full replacements. They never merge with the agent's configuration. A `tools` override therefore has to name every tool the session should have, old and new.

In this Python SDK call, `usual_tools` is the maintainer's list of the agent's regular tool definitions and `extra_tool` is the added definition:

```python
session = client.beta.sessions.create(
    agent={
        "type": "agent_with_overrides",
        "id": agent.id,
        "tools": usual_tools + [extra_tool],
    },
    environment_id=environment.id,
)
```

The same replacement rule covers `model`, `system`, `mcp_servers`, and `skills` whenever they are set to a value.